**Q: PreToolUse in Claude Code is only for blocking things, right?**

Blocking is just one of its uses. PreToolUse is the Claude Code hook that runs your script after Claude picks a tool and before that tool executes. Anthropic's December 11, 2025 hooks article suggests four uses for it. You can block dangerous Bash commands like `rm -rf` or force pushes. You can auto-approve safe, repetitive operations to reduce prompt fatigue. You can validate file paths before writes to prevent accidental overwrites. Finally, you can modify tool inputs to inject project-specific defaults, so the hook can change an action as well as stop or approve it.